Where an integration runs changes how it fixes a bare 404 `Not found` from Anthropic's Compliance API. The usual remedy, placing an `sk-ant-api01-` or `sk-ant-admin01-` key in `x-api-key`, is replaced on two platforms by authenticating with the platform's own credentials instead of a key. Those platforms are Claude Models on Google Cloud (Anthropic managed) and Claude Platform on AWS.